**HIPAA, FERPA, or customer-managed keys rule out customer billing**

When a customer requires HIPAA, FERPA, or customer-managed encryption key coverage for the Claude usage in your app, one payment option is off the table: charging that usage to their own Claude organization. Any one of the three needs is enough to exclude it. That option is Linked billing, which runs through an OAuth app registered with Claude Platform OAuth and is in beta. It should not be offered to such a customer.